As visitors walk between galleries, a museum guide app on Claude Haiku 5.5 injects a "current room" reminder, strips it on the next turn, and swaps entries in its tool list. Both tricks rewrite what was already sent. Claude Haiku 5.5 has preserved thinking, meaning each `thinking` block's `signature` records the top-level `system` prompt, the `tools` and all earlier messages, so the app loses reasoning after the edit (`drop_block`) or fails the request (`error`).

The Claude API feature to reach for is mid-conversation system messages and tool changes. It uses `role: "system"` messages, `clear_at`, and `tool_addition` / `tool_removal`. Room instructions go in as `role: "system"` messages, and gallery tools come and go through `tool_addition` and `tool_removal`. Defining a tool inside a message is a related capability that needs the `inline-tools-2026-09-15` beta.